**`refresh.resource` and `refresh.scope`**

`resource` and `scope` are optional strings in the `auth.mcp_oauth.refresh` block of the Anthropic Terraform provider's `anthropic_beta_vault_credential` resource. `resource` is the OAuth resource indicator; it cannot be updated in place, and changing it destroys and re-creates the credential resource. `scope` is the OAuth scope for the refresh request.

```terraform
# Inside auth.mcp_oauth.refresh
resource = "example_resource_indicator"
scope    = "example_scope"
```